**Q: Max number of MCP servers in a token count request?**

Twenty. On the Claude API's beta `POST /v1/messages/count_tokens` endpoint, which counts the tokens in a Message without creating it, the optional `mcp_servers` body parameter lists the MCP servers to be used in the request. It is an array of `BetaRequestMCPServerURLDefinition` objects and accepts at most 20 items (`maxItems: 20`).

A request with 25 MCP servers exceeds that limit, so you would need to trim the array to 20 or fewer entries. If the request uses no MCP servers, you can leave `mcp_servers` out entirely, since the parameter is optional.